The classic Zoom OAuth scope `phone:master` includes emergency and location APIs for sub accounts' Zoom Phone information. Emergency service locations are covered by Add an emergency service location, List emergency service locations and Get emergency service location details. The scope also lists List default emergency address users, List real time location for users, List detectable personal location users and List users permission for location sharing, according to the Zoom plugin's `classic-scopes.md` in Anthropic's knowledge-work-plugins repository.